Omar inherited a messy spreadsheet of bills that his gym franchise paid in advance. One equipment-service contract was cancelled in June, a new software license is missing, and several lines are tiny. The journal-entry-prep skill in the finance plugin of Anthropic's anthropics/knowledge-work-plugins repository has advice for each problem under prepaid expense amortization, the spreading of advance payments over their benefit period. It calls for maintaining an amortization schedule with start/end dates and monthly amounts, and for verifying that new prepaids are added to it promptly, which covers the missing license. It advises reviewing for prepaid items that should be fully expensed because the amounts are immaterial, so the tiny lines deserve a look. It also says to check for cancelled or terminated contracts requiring accelerated amortization, which is the question to ask about the June cancellation.